"Update the QBR deck," a sales director named Mei types into Claude Cowork, and Claude asks what the QBR deck is. When the draft arrives, it is longer and more formal than she likes.

Mei can fix both problems with global instructions, the brief written once in Settings that Claude references in every session. It should cover three things: who she is and what she does, the shorthand and acronyms she uses, and how she likes output delivered, such as format, length and tone. Her version might read:

```
I'm a sales director working on enterprise renewals.
"The QBR deck" is our quarterly business review presentation.
I want updates and briefs concise: lead with the recommendation,
keep background to one paragraph.
```

With the acronym defined, Claude doesn't have to ask what the deck is, and her delivery preferences are in place before the task starts.